Questions about how a university's Claude for Education data is retained and handled have one place to go. An Admin, Owner, or Primary Owner who wants policy FAQs from Anthropic, details of the terms of service, or information on privacy controls can find all three in the commercial customers collection at privacy.claude.com, which is Anthropic's Privacy Center.